**Q: A teammate wrote `@claude-bot` in a comment and nothing happened. Does the mention have to be exactly `@claude` as its own word?**

Yes. The trigger in Claude Code Action (`anthropics/claude-code-action`) uses word boundaries, so `@claude` must be a complete word. Variations such as `@claude-bot`, `@claude!` or `claude@mention` won't work with the standard trigger. Your teammate's comment was one of those variations, which explains the silence.

If the team wants a different wording to start Claude, customize `trigger_phrase`, the setting for the phrase that the action responds to. Without that change, write `@claude` as a whole word in the comment.